**Reading IDs in a Log: Which Memory Object Is This?**

Logs from an application built on Claude Managed Agents memory stores (public beta) tend to fill up with IDs. The prefix tells you what kind of object you are looking at and what it belongs to.

| Prefix | Object | Belongs to |
| --- | --- | --- |
| `memstore_` | memory store | the workspace |
| `mem_` | memory | one store |
| `memver_` | memory version | one memory |

A `memstore_...` ID names the whole collection of documents that persists across sessions. This is the ID to note when asking which collection a session used.

A `mem_...` ID names one text file in that collection. The file is addressed by its `path` and is capped at 100KB. Seeing many of these IDs is a healthy sign, since the recommended layout is many small files instead of a handful of large ones.

A `memver_...` ID names an immutable snapshot. Every mutation of a memory produces one, and its `operation` is `created`, `modified` or `deleted`. Several version IDs under one memory describe that file's history, which you can audit, roll back to a point in time, or redact.

The difference between the last two prefixes matters most when a secret has been saved by mistake. Deleting the `mem_...` object is only half of the fix. You also have to redact the affected `memver_...` versions, the ones that captured the secret. Collect both kinds of ID from the log before starting the cleanup.